**The full sequence for a browser detour**

Mei-Lin is designing an MCP server that posts to a user's blog host, which first needs the user's approval in a browser. She wants the order of messages before coding.

URL mode elicitation in the Model Context Protocol (specification 2026-07-28; the mode may change in future revisions) runs like this:

1. The client sends `tools/call` (id 1).
2. The server creates a `requestState` encoding the URL info and returns it in an `InputRequiredResult` containing `elicitation/create` in URL mode.
3. The client obtains the user's consent and opens the URL in the browser.
4. The client retries `tools/call` (id 2) with the accept response and the `requestState`.
5. The server uses `requestState` to discover the URL info. It may block until the request is fulfilled or respond with another `InputRequiredResult`.
6. After the browser interaction completes, the server continues processing and returns the result for id 2.